An office manager at a small relocation firm is deciding whether a housing add-on for Claude covers what her agents ask about: listings, property details, neighborhoods, values and mortgage costs. She wants to see exactly what it can call. The Zillow plugin in the Claude marketplace lists nine tools, meaning named functions the plugin makes available:

- `calculateHomeAffordability`
- `get_rent_zestimate`
- `get_zestimate`
- `get_zestimate_history`
- `get_zestimate_info`
- `interestRateMortgagePaymentSimulator`
- `zillow_city_neighborhood_real_estate_information`
- `zillow_property_details_by_address_or_name`
- `zillow_property_search`

Reading the names against her needs, she finds a search tool, an address-or-name lookup, a city and neighborhood tool, four tools for Zestimates (Zillow's estimates), and two for affordability and mortgage payments.